**Repeating the same settings for every built-in tool on my Claude Managed Agents agent seems tedious. Is there one place to set a baseline for all of them?**

Yes, that place is `default_config`. It is an object inside the `agent_toolset_20260401` entry, which is the built-in agent toolset in the `tools` array you send to `POST /v1/agents` under the `managed-agents-2026-04-01` beta. It holds the default settings for the toolset's tools:

```json
"default_config": { "enabled": true, "permission_policy": { "type": "auto" } }
```

This baseline turns the tools on and applies the `auto` permission policy. Under `auto`, a tool call can pause for your approval, and you should answer `deny` when nobody is watching the run. Exceptions for particular tools go in the neighboring `configs` array, where an object such as `{ "name": "web_search", "enabled": false }` overrides the default for that one tool.